Before rolling out a new tool, Kenji, an engineering manager at a logistics firm, wants to tell his team which jobs are suited to asking an AI helper from their chat workspace. Anthropic named three uses for Claude Code in Slack when it announced the beta research preview on December 8, 2025. The first is bug investigation and fixes: asking Claude to investigate and fix bugs as soon as they are reported. The second is quick code reviews and modifications, meaning Claude implements small features or refactors code based on team feedback. The third is collaborative debugging: when team discussion supplies crucial context, such as error reproductions or user reports, Claude can use it to inform its debugging approach. Kenji lists these three in his note, each started by tagging Claude in Slack.